**Q: I have a distributed systems background. Is a parallel agent workflow basically fan-out/fan-in?**

Yes, Anthropic makes that comparison itself: its March 2026 article on agent workflow patterns says the approach resembles the fan-out/fan-in pattern from distributed systems. Independent tasks are distributed across multiple agents that execute simultaneously. The same or related work goes to each agent, each processes it independently without handing off work to the others, and their outputs are then aggregated or synthesized. When tasks don't depend on each other, this can lead to faster completion. The tradeoffs Anthropic names are higher cost, from multiple concurrent API calls, and the need for an aggregation strategy.